A protein chemist ends each week with a folder of exports from three machines: a spreadsheet from one, a comma-separated file from another, and a plain text dump from the third. She copies columns by hand into a master sheet so that the results line up.

Claude's Instrument Data to Allotrope skill, named `instrument-data-to-allotrope`, does that reshaping. It takes raw laboratory instrument output files, such as CSV, Excel and TXT files, and converts them into one of two standardized outputs: Allotrope Simple Model (ASM) JSON, or flattened 2D CSVs. The chemist adds the skill to Claude.ai by uploading its ZIP file, which requires code execution to be on, and then has Claude convert the three exports. She can ask for ASM JSON when she wants the Allotrope format, or for a flattened 2D CSV when a table suits her work.